**Q: Anthropic seems to have two architect certifications for Claude. I've been a solution architect for years and can't tell them apart from the names. What's the difference?**

A: The two credentials differ in level and in subject matter. Claude Certified Architect: Foundations is for solution architects who design and build agent systems with Claude. Claude Certified Architect: Professional is the advanced credential: it covers integration architecture, governance and evaluation, and Anthropic describes it as built for the scale of large enterprises. The Foundations credential already existed when Anthropic expanded the Claude Certification Program on July 23, 2026, while the Professional credential was one of the three new certifications announced that day.